The head of a marketing operations group notices that her AI agents finish what they are assigned and nothing more. She would like them to suggest work too, but she has no shared way to judge which suggestions are worth pursuing.

Lesson 3 of Anthropic's article "Building effective human-agent teams" answers this with a north star: an ambitious, wide-reaching goal that helps a team decide which tasks and workstreams are the right ones. The article says the most important agents at Anthropic proactively suggest new projects, and that this often happens when a team that already gave its agents rich context and clear roles adds a north star. At Anthropic, humans always set it. They discuss, debate and document the goal, grounding it in the company's mission and business goals. For her group, the first step is for the people to agree on the goal and write it down.